A catalog of anticipated crises, an upgrade strategy for every one of them, a map of the project ensemble (the family of related projects), and resilience rituals and protocols are what a researcher holds after one phase of the Bio-Research plugin's scientific-problem-selection workflow. During that phase the researcher searches the literature for second-generation projects born from failures, ways others capitalized on adversity, and productive pivots in history. Anthropic's workflow labels the search Literature Integration Point 5, and the phase is Skill 6, Adversity Preparation.